**`tool_removal`: shape and placement**

A `tool_removal` block removes a tool partway through a Claude API conversation. It belongs to the mid-conversation tool changes beta (header `inline-tools-2026-09-15` or `mid-conversation-tool-changes-2026-07-01`; models such as Claude Opus 5.6, not Claude Sonnet 5). The application appends a system message to `messages[]`, written here in Python:

```python
{"role": "system", "content": [
    {"type": "tool_removal", "tool": {"type": "tool_reference", "name": "get_weather"}},
]}
```

Placement is restricted: the message must sit immediately before an assistant message, or be last in `messages`.